One terminal tab has been off limits all afternoon. It shows an agent translating a museum's audio-guide scripts, and the developer fears that leaving it will kill the job or lose what has scrolled past.

Neither happens. The tab runs `ant beta:sessions connect` (`ant` CLI 1.32.0 or later), which attaches to a Claude Managed Agents session, and leaving the view only detaches from it. Ctrl+C detaches, and so does Ctrl+D when the input line is empty. The session keeps running either way.

To pick the work up later, the developer runs the same command with the same session ID:

```bash
ant beta:sessions connect sesn_011CZkZAtmR3yMPDzynEDxu7
```

Reconnecting loads the session's full history, including whatever the agent did in the meantime. Because Ctrl+C doesn't halt the agent, stopping it mid-run calls for a different key: Esc, which interrupts the agent while it's running.